Style Advisor, J.Crew's AI stylist built with Claude, was launched on November 12, 2026 to change the usual pattern of online shopping. That pattern proceeds one product at a time: a customer who finds a sweater has to search again for the pants and shoes that go with it. Style Advisor instead helps customers on JCrew.com shop by complete outfit.